Everything appears to be installed on Omar's computer. The motion designer added Blender in Claude Desktop and put the matching add-on into Blender, yet Claude still can't see the title sequence he is animating.

The missing step is starting the connection, which the Blender connector requires from inside Blender each time he works. The add-on provides an MCP server, named for the Model Context Protocol on which the connector is built, and Omar turns it on like this:

1. Open the Blender project.
2. Go to Edit > Preferences > Add-ons.
3. Find the BlenderMCP tab and enable it or click 'start MCP server'.

With the connection started and Claude Desktop running on the same machine as Blender, Claude can access the open scene through Blender's Python API.